Progressive token accumulation describes how the context window fills in standard Claude API requests. Each turn has an input phase, made of all previous conversation history plus the current user message, and an output phase, whose response joins the input of the following turn. Earlier turns are preserved completely, so the total keeps growing. Chat interfaces such as claude.ai can also manage the context window on a rolling "first in, first out" basis.